# Who does what when the old MCP tunnel install is retired

Retiring the original install of a Claude Enterprise MCP tunnel involves both the person who operates the deployment and an Owner (Owner or Primary Owner) of the claude.ai organization. The context is a certificate option change, in which a second install with the new option replaces the first.

## Before the change starts

Confirm together that no certificate authority (CA) replacement is unfinished on the tunnel. The option change may begin only after any such replacement is complete.

## The operator's sequence

Begin once the second install has passed the setup page's tool call test, and keep this order:

1. **Move added hosts.** Docker Compose hosts that you added are still on the first install's CA, even though the second install is now up. Remove each host and add it again from the second install, working with that host's own name and directory.
2. **Remove the first install**, unless it was removed early. Use the install name and directory that belong to the first install, not those of the second.
3. **Add back hosts** that were taken out earlier in the change, using the second install as their first host.
4. **On Helm, optionally raise** the second install's `gateway.replicaCount` and apply the change.

## The Owner's decision

The Owner acts during removal of the first install, whenever that removal takes place. The question is whether anything else still uses the first install's CA. If nothing does, the Owner revokes it. If another install depends on it, the CA stays, because requests fail when a CA in use is revoked.

Added hosts are moved in step 1, so they no longer rely on the first install's CA when the Owner decides in step 2.